MCP tunnel releases is the list where Anthropic gives the versions and digests for MCP tunnels in Claude Enterprise. To verify a release before an install or upgrade, an operator takes the chart version and three digests from it, each beginning with `sha256:`. The registry is the wrong place to get these values, because older signed releases pass the signature check too. If the signing identity changes, the same list supplies the new value for `--certificate-identity-regexp`.